The Admin API steps for customer-owned storage are reused when a company sets up Enterprise Frontier Safeguards (EFS) for its customers on Claude Platform by API. They form the basis of step 3, which connects the bucket, and step 4, which creates the workspace that has EFS on. Calls in these two steps use a credential obtained by following "Authenticate your requests". The credential meant for onboarding calls is a different one and shouldn't be used here.